A theater props builder flashed an M5Stack device earlier in the week, and today it seems off: he isn't sure that the speaker sounds or that the buttons respond. For a flashed device where something feels broken, the m5-onboard skill in the cwc-makers plugin points to `smoke_test.py`. The script checks four things: the I2C bus, the LCD, the speaker and the buttons.

The skill's decision tree sends a second kind of question to the same script. When a user wants to know what is on the bus or what the device can do, the answer is again `smoke_test.py`. Like the skill's other scripts, it lives in the local clone of `moremas/build-with-claude` that the `/maker-setup` command creates, and it is run from that clone's `onboard/` directory.